An actuary at an insurer has inherited a large spreadsheet of reserve calculations. He suspects that a formula is broken somewhere, and he also has to write the explanatory text for an upcoming filing.

Insurance teams can bring both jobs to Claude for Financial Services, Anthropic's package for banks, insurers, asset and wealth managers, and fintech firms. It reviews actuarial workbooks and regulatory filings directly in Excel, so the work stays in the app where the spreadsheet already lives.

Claude has three tasks here: it validates formulas, flags anomalies, and drafts filing narratives. The team retains sign-off on reserves, the funds set aside for future claims. The actuary would examine whatever Claude flags, edit the drafted narrative, and keep the approval of the reserve figures in human hands.